Team insights is one of the insights offered by Activity Metrics, the productivity metrics tracking built into Claude Code. It shows metrics for individual developers, including average daily spend and lines per day. Anthropic's guide "Scaling agentic coding across your organization" lists team insights together with lines of code accepted, suggestion accept rate, activity trends and spend tracking.